`Cache-Control: private, max-age=604800, immutable` is the header on full tiles of the Access Transparency transparency log (beta), which the Compliance API serves under `/v1/compliance/transparency_log/tile/`. A full tile is immutable. A partial tile, addressed with the `.p/{width}` suffix, is superseded as the tree grows, so it is served with `Cache-Control: private, no-store` instead. Entry bundles, which hold leaf entries rather than hashes, are cached by the same rules.